**Q: Our front end is Vue. I assumed Zoom's prebuilt video UI only works in React apps. Are we out of luck?**

A: You are not. According to the Zoom plugin's `ui-toolkit/web` skill, the Zoom Video SDK UI Toolkit (Zoom's prebuilt video interface library for the web) is framework agnostic and works with React, Vue, Angular, Next.js and vanilla JS. The skill also calls it customizable in two respects: you choose which features to enable, and you can customize themes. Chat, screen share, settings and virtual backgrounds come built in.